Operators who manage the Kubernetes Secret by hand on a Helm-deployed Claude Enterprise MCP tunnel leave the current Secret in place during a connect token replacement and create another one. The token is typed at a prompt with `read -rs TOKEN` and reaches `kubectl` on standard input:

```bash
(
  printf 'Connect token: '; read -rs TOKEN; echo
  [ -n "$TOKEN" ] && printf %s "$TOKEN" |
    kubectl -n mcp-tunnel create secret generic "tunnel-connect-$(date +%Y%m%d%H%M)" \
      --from-file=connect-token=/dev/stdin
)
```

An install with a different name uses it instead of `mcp-tunnel`. The output gives the name of the new Secret, which starts with `tunnel-connect-` and holds the token under the key `connect-token`.